The orchestrator-worker pattern is a common multimodel design on Claude Platform in which an orchestrator model delegates bulk work to worker models. The workers are lower-cost models, and they receive the high-volume portion of the job. The orchestrator is the model that hands that work out. This serves the aim of multimodel strategies in general, which pair a lower-cost model with a frontier model so that most tokens are billed at the lower rate.